A backend developer is writing a remote MCP server that will retrieve web pages on Claude's behalf, and the draft tool takes the address in a parameter called `link`. That name has to change before the tool can stand in for the app's fetch.

In Claude Desktop on 3P, the string `replacesBuiltinTools.WebFetch` in the server's `managedMcpServers` entry (its administrator-managed definition) names the tool that returns a page as text. The tool gets the page's URL in an argument named `url`, so the developer renames the parameter. The administrator then supplies the tool's name, in this case `get_page_text`:

```json
"replacesBuiltinTools": { "WebFetch": "get_page_text" }
```

Leaving `WebFetch` unset keeps Claude Desktop's own fetch. Only one server should carry `replacesBuiltinTools`, or web fetch turns off, and `allowedEgressHosts` and the sandbox do not limit what that server reaches.